Three things pull against each other when a developer selects a Claude model for customer service chat: what it costs, how accurate it is, and how quickly it responds. The hardest support cases add a further demand, since they call for deep reasoning sustained over lengthy conversations with many steps. The model to try first, because it balances the three factors and is suited to those hardest cases too, is Claude Opus 5.6.